# How to make a first call to Get Cost By Dimension on the Claude API

Get Cost By Dimension (`GET /v1/organizations/analytics/cost`) reports an organization's cost in USD over a date range, optionally broken out by dimensions such as model or workspace. The endpoint is in beta. It needs an API key with the `read:analytics` scope or an Admin API key, and organizations with HIPAA readiness enabled cannot use it: their requests return a 400 error.

**Step 1. Send the smallest useful request.** Only a start time is supplied here:

```bash
curl -G https://api.anthropic.com/v1/organizations/analytics/cost \
    -H 'anthropic-version: 2026-10-21' \
    -H 'anthropic-beta: analytics-usage-cost-2026-08-24' \
    -H "Authorization: Bearer $ANTHROPIC_API_KEY" \
    -d 'starting_at=2026-09-01T00:00:00Z'
```

The `-G` flag makes curl send `starting_at` in the query string of a GET request. Two headers accompany the bearer token: `anthropic-version` set to `2026-10-21`, and `anthropic-beta` set to `analytics-usage-cost-2026-08-24`. Anthropic's examples for Claude Platform on AWS and for Google Cloud (Anthropic managed) carry this identical pair.

**Step 2. Look at the envelope.** A successful 200 body has four fields at the top level. `data` is the array of result rows, `data_refreshed_at` is the timestamp of the export that served the response, `has_more` says whether another page exists, and `next_page` holds the cursor for that page.

**Step 3. Open a row.** In Anthropic's example response, an entry of `data` has four parts: a `cost` object with the figures, a `group` object with the dimension values that the row stands for, and the timestamps `starting_at` and `ending_at` that bound its period. Because the request above sets neither `group_by[]` nor `time_bucket_width`, a single row aggregates the whole range.